**The `plugin_id` path parameter**

`plugin_id` is the one path parameter of List Plugin Installation Settings, the Claude API endpoint `GET /v1/organizations/plugins/{plugin_id}/installation_settings` in the Plugins API for Claude Enterprise organizations. It is a string holding the ID of the Plugin whose installation settings are being read. Plugin IDs carry the prefix `plugin_`, as in `plugin_01JyHfbRkZvD1gW7oTqXc3Ne`.